For the React Native CLI to find the Android SDK and adb (Android Debug Bridge) in a Zoom Video SDK project, two places need attention. In the project, the file `android/local.properties` should exist with a valid `sdk.dir` value. In the shell running `react-native run-android`, the variables `ANDROID_HOME` and `ANDROID_SDK_ROOT` should be set, and PATH should include `platform-tools`. The Zoom plugin for Claude lists these steps in its "Common Issues" guide, kept in anthropics/knowledge-work-plugins.